# How to find and plot differentially expressed genes with totalVI

This procedure follows the CITE-seq reference (`citeseq_totalvi.md`) in the scvi-tools skill of Anthropic's Bio-Research plugin, kept in the repository anthropics/knowledge-work-plugins. CITE-seq measures RNA and surface proteins, and totalVI models the two jointly. The steps assume a trained totalVI model named `model` and an AnnData object `adata` whose cells have been grouped by `sc.tl.leiden`, with labels in the `leiden` column.

**1. Save the normalized RNA.** The normalization call yields two outputs. Only the first, the RNA, is needed here, so the protein output goes to the throwaway variable `_`.

```python
rna_normalized, _ = model.get_normalized_expression(
    return_mean=True
)
adata.layers["totalVI_normalized"] = rna_normalized
```

**2. Compare two clusters.** Group by the Leiden labels and name the two clusters as strings.

```python
de_rna = model.differential_expression(
    groupby="leiden",
    group1="0",
    group2="1"
)
```

**3. Keep the significant genes.** A gene must pass two tests: its `is_de_fdr_0.05` value is true, and the absolute value of its `lfc_mean` exceeds 1. A gene that meets only one condition is dropped.

```python
de_sig = de_rna[
    (de_rna['is_de_fdr_0.05']) &
    (abs(de_rna['lfc_mean']) > 1)
]
print(f"Significant DE genes: {len(de_sig)}")
```

**4. Plot the first 20.** The dot plot takes the first 20 entries of the filtered table's index, arranges them by Leiden cluster, and reads expression from the layer written in step 1.

```python
sc.pl.dotplot(
    adata,
    var_names=de_sig.index[:20].tolist(),
    groupby="leiden",
    layer="totalVI_normalized"
)
```

The last step depends on the earlier ones: it needs the `totalVI_normalized` layer from step 1 and the `de_sig` table from step 3.